Someone on a food bank's small tech team launched an unusually expensive run of the delivery-routing agent on Saturday, and nobody remembers who. Rather than asking around in chat, a developer can open the Sessions page of the Claude Console at `platform.claude.com/sessions`. For Claude Managed Agents (beta), this page lists every session in the workspace and gives each one's status, agent, token usage, cost, creator and creation time. Scanning the cost and creation time finds the Saturday run, and the creator entry says who started it.

Selecting that session opens the session viewer, where the agent's activity can be inspected without writing code. Access to the viewer is limited to Developers and Admins, so a teammate with neither role has to ask one of them to look.